A content spec listing what a page must cover is one output of the content planning that Claude users can do with the Rampify plugin. The planning draws on real demand: keyword volumes researched for the user's market, keywords grouped into clusters according to the page that should rank, and a comparison of each need with what Google and its AI Overview already display. Rampify's listing in the Claude marketplace describes all of these steps.